**Q: Claude hit `max_tokens` halfway through a streamed `write_file` call, but `block.input` parsed without complaint. Safe to run?**

No. With eager input streaming, enabled by `"eager_input_streaming": True` on the tool definition, the Anthropic Python SDK's tolerant parser turns truncated input into a valid partial object. A clean parse therefore doesn't show that the input is complete. The signal is `stop_reason == "max_tokens"` on a Claude API response that contains `tool_use` blocks:

```python
tool_uses = [b for b in response.content if b.type == "tool_use"]
if tool_uses and response.stop_reason == "max_tokens":
    raise RuntimeError("tool input truncated; retry with a higher max_tokens")
```

Leave the tool unexecuted and retry the request with a larger `max_tokens`. In this code, `response` is the message returned by `stream.get_final_message()`.